A biology graduate student wants to call Claude from the Python notebook where she already analyzes her field data. She has an API key, and her first idea is to paste it into a cell as a string that every later cell reuses.

The Anthropic Python SDK makes that unnecessary. It is installed with `pip install anthropic`, or from inside a notebook cell:

```python
%pip install anthropic
```

Next she imports the package and creates a client, the object that sends requests to the Claude API:

```python
import anthropic

# Reads ANTHROPIC_API_KEY from the environment
client = anthropic.Anthropic()
```

Called with no arguments, `anthropic.Anthropic()` reads the key from the `ANTHROPIC_API_KEY` environment variable, so she sets that variable before running the cell. From there, `client.messages.create` sends her prompts to a Claude model.